A software architect is sketching how her team's services talk to each other. She writes diagrams as text, and she wants to see the picture while she works with Claude, and to learn whether her text has mistakes before it goes to colleagues.

Mermaid Chart, a plugin listed in the Claude marketplace, is described as covering those needs. According to its listing, it validates Mermaid syntax, meaning the text in which the diagram is written, and it renders diagrams as high-quality SVG. The listing also says the plugin displays diagrams instantly in an interactive UI where users can preview, zoom, and iterate in real time. For the architect, that would mean checking the text, viewing the drawing, zooming in on a crowded area and revising it. The marketplace page for Mermaid Chart has an "Add to Claude" link, which opens in a new tab.